**Reading the headers of an MCP `events/poll` request**

A Streamable HTTP request to a server implementing the Model Context Protocol Events extension proposal (SEP-3415, created 2026-10-05) might begin:

```http
POST /mcp HTTP/1.1
Mcp-Method: events/poll
Mcp-Name: incident.created
Mcp-Param-Region: us-west1
```

The first header gives the JSON-RPC method and the second gives the event name. The third repeats a subscription argument whose value is `us-west1`. It appears because the server's `inputSchema` for this event type annotates the `region` property with `x-mcp-header`, and the annotation's value supplies the header suffix:

```jsonc
"region": { "type": "string", "x-mcp-header": "Region" }
```